**Q: The `gap` field keeps timing out on our large TRES dataset. I believe `assetBalance` exposes the same number under another name. Can I use that instead?**

Yes. According to the `tres-recon-gaps` skill in the TRES Finance plugin for Claude Code, `assetBalance.reconciliation` holds the same value as `gap` and is the more reliable substitute when `gap` times out on large datasets. The two queries differ in scope. The `reconciliation` query takes an `endDate` parameter and returns `gap` with basic balance fields. The `assetBalance` query returns `historicalBalance`, `reconciliation` and `fiatValue { value, unitPrice }`, and the skill prefers it for enriched data.